# Skills, Hooks and Status Lines in Claude Code 2.1.152 and 2.1.153

Skills, hooks and status line commands are three ways that users extend Claude Code. Versions 2.1.152 and 2.1.153 gave each of them new abilities.

## Restricting tools

From version 2.1.152, a skill or slash command can set `disallowed-tools` in its frontmatter, the block of settings at the top of its file. The setting removes tools from the model while the skill is active.

## Loading skills mid-session

Version 2.1.152 introduced two ways to re-scan skill directories. A user can type `/reload-skills`, which performs the re-scan without restarting the session. A hook on the `SessionStart` event can return `reloadSkills: true`, which makes skills that the hook itself installed available in that same session. `SessionStart` hooks also gained control of the session title, which they set through `hookSpecificOutput.sessionTitle` on startup and on resume.

## Changing displayed text

A new hook event, `MessageDisplay`, also arrived in 2.1.152. Hooks on this event can transform assistant message text, or hide it, as it is displayed.

## Sizing status line output

Version 2.1.153 began passing two environment variables, `COLUMNS` and `LINES`, to status line commands. A script reads them in order to size its output to the terminal width. This shell line prints both values:

```bash
echo "$COLUMNS x $LINES"
```

## Summary

| Feature | Identifier | Version |
|---|---|---|
| Remove tools during a skill | `disallowed-tools` | 2.1.152 |
| Re-scan skills by command | `/reload-skills` | 2.1.152 |
| Re-scan skills from a hook | `reloadSkills: true` | 2.1.152 |
| Set the session title | `hookSpecificOutput.sessionTitle` | 2.1.152 |
| Transform or hide messages | `MessageDisplay` | 2.1.152 |
| Terminal size for status lines | `COLUMNS`, `LINES` | 2.1.153 |